Blast Radius, a mod for Claude Code that holds risky shell commands until the user answers, treats a force push as risky. It recognizes `git push --force` and also the forms `-f`, `--force-with-lease` and `+ref`. Its report lists the commits on the remote branch that the local HEAD doesn't have, which are the commits that the push would drop. Before release, force pushes were checked against the mod's command classifier only and were not run in a live session.